**Code review: a Claude Code MessageDisplay hook that logs finished messages**

The script under review is a Bash command hook on MessageDisplay, the Claude Code event that runs for each batch of assistant text as it streams to the screen. It should record one line per completed message.

```bash
#!/bin/bash
input=$(cat)
[ "$(jq '.delta == ""' <<<"$input")" = "true" ] && exit 0
if [ "$(jq '.final' <<<"$input")" = "true" ]; then
  jq -r '.message_id' <<<"$input" >> finished.log
  echo '{"systemMessage": "message logged"}'
fi
```

**Line 3 loses messages.** It exits whenever `delta`, the new text, is empty. In interactive runs, a message that ends on a newline has an empty `delta` in its last batch, so the script quits before the `final` check. Delete the line. The end-of-message signal is `final`, not the presence of text.

**The `final` check is right.** Exactly one batch per message has `final` set to `true`, which gives one log line each. If the log later needs ordering within a message, use `index`, the zero-based batch position. Batch boundaries follow how the text streams, so no logic should expect lines grouped a certain way.

**The logged id won't join to transcripts.** `message_id` is a UUID that stays constant across a message's batches, which makes it a good grouping key. It isn't the API `msg_…` id, though, and it can't be correlated with transcript message ids.

**The `echo` has no effect.** Claude Code discards `systemMessage` from this event, and `continue` too, acting on `displayContent` instead. MessageDisplay has no decision control, so it can't block the message or change the transcript or what Claude is sent.